Tenants of a property-management app each have an ongoing maintenance thread with an agent. The developer updated the agent to a newer model ahead of the old model's retirement, and new threads work. Older threads now fail every time a tenant sends a message.

Each thread is a session in Claude Managed Agents (beta). A model update takes effect on sessions created afterward, and a session that already exists can't change its model. Once the model behind such a session is retired, every new turn fails, and the client receives a `session.error` event of type `model_request_failed_error`.

Sending the message again won't help, since each further turn in that session fails the same way. The developer creates a new session with the updated agent for each affected tenant. Doing this before the retirement date on the Model deprecations page avoids the failed turns.